**Timeline: a first run of the commercial-legal cold-start interview**

This is what the cold-start-interview skill, in the commercial-legal plugin of Anthropic's claude-for-legal repository, lays out for Claude on first use.

**Before proceeding.** If a CLAUDE.md sits at the old cache path `~/.claude/plugins/cache/claude-for-legal/commercial-legal/*/CLAUDE.md` and none exists at the config path, it is copied forward.

**Before the orientation.** If the working directory is inside a project, Claude is to warn once that a project-scoped install reads only files in that directory. Documents in Downloads, Documents or Dropbox call for a user-scoped install, covered in QUICKSTART.md. The user confirms whether to continue or pause to reinstall. In the home directory, this check is silently skipped.

**The fork.** A preamble says the plugin serves people who review, negotiate and manage commercial contracts (vendor agreements, SaaS MSAs, NDAs, renewals), offers `/legal-builder-hub:related-skills-surfacer` to everyone else, and waits for a choice of quick or full setup.

**The orientation.** The user learns that the plugin maintains a practice profile (playbook positions and an escalation matrix), a renewal register with cancel-by dates, a deviation log and a playbook proposal queue, and that it runs NDAs, vendor agreements, SaaS subscriptions and renewals against the team's playbook and escalation matrix.

**Company questions.** If `~/.claude/plugins/config/claude-for-legal/company-profile.md` is missing, these are asked after the fork and orientation and saved per `references/company-profile-template.md`, so that the other legal plugins can skip them. If the file exists, a one-line confirmation is shown, and the questions are skipped once the user confirms.

**The write.** Using `${CLAUDE_PLUGIN_ROOT}/CLAUDE.md` as its scaffold, the finished practice profile goes to `~/.claude/plugins/config/claude-for-legal/commercial-legal/CLAUDE.md`.